**No session IDs on the new MCP protocol version**

A Model Context Protocol (MCP) server that speaks the sessionless protocol version cannot choose to generate session IDs. What most official SDKs previously offered as an optional stateless mode, for example `sessionIdGenerator: undefined` in the TypeScript SDK, becomes the sole way for such a server to operate. The proposal behind this change is SEP-2567, "Sessionless MCP via Explicit State Handles", created on 2026-03-11. Its restriction covers servers on the protocol version that it introduces, not servers that remain on earlier versions.